Execute and Sustain are the third and fourth stages of the change management framework in the change-request skill of Anthropic's Operations plugin, following Assess and Plan. Execute consists of announcing the change and explaining the "why", training and supporting people, monitoring adoption, and addressing resistance. Sustain consists of measuring adoption and effectiveness, reinforcing new behaviors, addressing lingering issues, and documenting lessons learned.